**Does filtering by workspace give me only the telemetry destinations that are currently enabled?**

It doesn't. On the Claude API's beta endpoint `GET /v1/organizations/telemetry_destinations`, the `workspace_ids[]` filter looks at workspace coverage, and destinations in either state can match. Appearing in the filtered list tells you that a destination covers at least one of the workspaces you sent. It doesn't tell you that the destination is enabled.

To pick out the enabled ones, read each destination's `state` object in the response and filter in your own code. An enabled destination looks like this:

```json
"state": {
  "type": "enabled"
}
```